# Troubleshooting: Missing or Unfocused Results from the Candid Connector in Claude

This entry applies to the Candid connector, the beta integration for paid Claude plans through which Claude searches Candid's nonprofit and foundation data.

## A specific organization does not appear

**Likely cause:** The name you used may not match the record, or the organization may fall outside the strongest area of coverage. Candid is most comprehensive for US organizations, especially IRS-registered 501(c)(3) organizations and US grantmaking foundations.

**What to try:**

- Search by the organization's EIN.
- Try alternate names or acronyms.
- Broaden your search terms.

If the organization is based outside the United States, keep in mind that coverage is strongest for US-registered nonprofits.

## The results are scattered or not relevant

**Likely cause:** The location is too wide. A request for "organizations in the Northeast" is too broad for the connector to work at its best.

**What to try:** Name a specific place, as in "nonprofits in Brooklyn, New York" or "foundations serving rural Montana communities." It also helps to describe the work itself and not only supply keywords, for example "funders supporting immigrant and refugee integration programs."

## You are unsure how current a result is

**Explanation:** The connector reaches two kinds of content, and they refresh differently. Organization data is updated regularly from IRS filings, official registrations and direct input. The knowledge base and the news feed are updated continuously.

## Still stuck

Candid-specific questions go to partnerships@candid.org.